# How to test the runner egress rule on a Linux VM

These steps apply to Claude Code self-hosted runners that run directly on a Linux VM and use the self-hosted Agent Proxy, which is in public beta. The egress rule restricts what a runner may reach, and `egress-check.sh` is the Bash script that probes it, printing `PASS` or `FAIL` for each path.

1. Start a throwaway VM from the runner image, under the same rule and with the same hosts entry as your runners. Leave the outbound rules of any firewall outside the VM off, so that only the egress rule blocks traffic.
2. Set the script's values. A runner directly on a VM uses `NODE=none`, and `KUBE_API` is `none` outside Kubernetes.
3. Run the script as root. Root passes through the egress rule, which makes this the control run.
4. Run it again under the rule, with the same settings as the runner unit:

```bash
sudo systemd-run --quiet --pipe --wait -p User=claude -p NoNewPrivileges=yes -p CapabilityBoundingSet= -p 'RestrictAddressFamilies=AF_UNIX AF_INET AF_INET6 AF_NETLINK' -p 'SystemCallFilter=~@keyring io_uring_setup io_uring_enter io_uring_register' -p SystemCallErrorNumber=EPERM -p SystemCallArchitectures=native -p TemporaryFileSystem=/run:ro -p PrivateTmp=yes bash -s < egress-check.sh
```

5. Read the second run. The rule passes when every line begins with `PASS` and the script exits 0. When a kernel setting or a path that should be blocked shows `FAIL`, look at the matching setting in the egress rule and remove or change whatever is letting the request through.

One exception applies to metadata. If a cloud control covers metadata, a `cloud credentials` line can print `FAIL`. In that situation, confirm instead that no credentials or token come back.